**Decision guide: does the OpenSTAAD MCP Server fit your work?**

The OpenSTAAD MCP Server, from Bentley Systems Inc., lets Claude interact with Bentley STAAD.Pro models. Four questions help decide whether it suits a given setup.

*Is STAAD.Pro on your machine?* The server needs STAAD.Pro installed locally, and it needs the program to be running. If you lack it, the first step is a download from www.bentley.com/software/staad.

*Is your time going to the kind of task it targets?* The server is meant for time-consuming work on models. Load case definition, data extraction and repetitive property setting are the examples that Bentley gives. If those jobs fill your day, they are ones that Claude can perform through the server.

*Do you keep several models open?* An instance is one running copy of STAAD.Pro. The server can connect to multiple running instances at the same time, so that tasks are parallelized across models. Someone with the same extraction to perform on several models would be using this capability, which the listing calls multi-instance support.

*Do you want to know where the server does its processing?* Bentley's listing labels the server "privacy-first" and makes three statements under that label: all processing happens locally on the user's machine, no data is sent to the cloud, and there is no telemetry. These are Bentley's claims about its own server.